The constructor of `Anthropic::FoundryClient`, the Anthropic Ruby SDK's class for Microsoft Foundry, takes `resource:` together with `api_key:`. For Microsoft Entra ID, `azure_ad_token_provider:` takes the place of the API key. Setting the environment variables `ANTHROPIC_FOUNDRY_RESOURCE` and `ANTHROPIC_FOUNDRY_API_KEY` is the alternative to constructor arguments. The class ships inside the main `anthropic` gem.

```ruby
client = Anthropic::FoundryClient.new(resource: "your-resource", api_key: "your-api-key")
```